**Lab exercise: fill in the blanks in Go batch calls**

Complete each fragment for the Claude Go SDK's Message Batches API, which processes groups of Messages API requests asynchronously. Solutions follow each task.

**Task 1.** Finish the cancellation: `client.Messages.Batches.Cancel(ctx, batch.ID, ____)`.

*Solution.* The blank is `anthropic.MessageBatchCancelParams{}`. It can't be left out: the context and batch ID must be followed by the params struct, empty or not.

**Task 2.** Print the IDs of existing batches using a `Limit` of 20, and stop the program if listing fails.

*Solution.*

```go
iter := client.Messages.Batches.ListAutoPaging(ctx, anthropic.MessageBatchListParams{Limit: anthropic.Int(20)})
for iter.Next() {
    fmt.Println(iter.Current().ID)
}
if err := iter.Err(); err != nil {
    log.Fatal(err)
}
```

**Task 3.** A batch must allow `max_tokens` as high as 300,000. Name the service, the creation struct and the field value, and state any condition on the model.

*Solution.* The batch is created through `client.Beta.Messages.Batches` with a `BetaMessageBatchNewParams` struct containing this field:

```go
Betas: []anthropic.AnthropicBeta{"output-300k-2026-03-24"},
```

This is a beta feature, and the requests must use a supported model. An answer naming Claude Opus 5.6 or Claude Sonnet 5.6 is wrong, because neither model is supported.

**Task 4.** The batch from Task 3 has been submitted. Which types replace `MessageBatchGetParams`, `MessageBatchResultsParams` and `MessageBatchSucceededResult` in the rest of the program?

*Solution.* On `client.Beta.Messages.Batches`, the polling loop passes `BetaMessageBatchGetParams`, the call that fetches results passes `BetaMessageBatchResultsParams`, and the success case in the type switch is `BetaMessageBatchSucceededResult`. Changing only the creation code leaves the job incomplete, since the `Beta` twins apply to these later steps as well.